**Q: A while back our organization opted out of global routing so Claude would run only in the US. Now there are new data residency controls. Do we have to rush out a code change that adds a parameter to every call?**

No code change or other action is needed. Workspaces of organizations that used the legacy global routing opt-out were migrated automatically to these settings:

```
allowed_inference_geos: ["us"]
default_inference_geo: "us"
```

The first setting limits the workspace to US inference, and the second makes `"us"` the fallback when a request omits `inference_geo`. All Claude API requests using keys from your workspace continue to run on US-based infrastructure.

For pricing, legacy models are unaffected by the migration. On Claude 4.6 and later models, US-only inference is priced at 1.1x the standard rate.